**Q: I assumed that disabling memory for our Claude Enterprise organization wipes everything Claude has saved about members. Correct?**

That assumption is mistaken. On Claude Team and Enterprise plans, turning memory off at the organization level doesn't delete existing memory entries. They also stay in data exports, and Claude can use them again if an owner turns memory back on.

There is a side effect to plan for: while memory is off, users can't view or delete their entries in Settings. Members who want to remove individual memories have to do so while memory is on. If the organization has a custom data retention period that covers chats, that period still applies while memory is off.